Marco manages a small mobile team and wants to try having an AI draft an implementation plan before anyone codes. He assumes he must first set up new tooling and is putting together a long checklist.

The list is short. In Claude Academy's AI-native SDLC playbook, the plan mode play (the practice of starting Claude Code sessions in plan mode, where Claude reads the codebase without changing it) has one piece of infrastructure: Claude Code with access to the repository. The prerequisite is the intent artifact, meaning `intent.md` or `spec.md`, if one exists. A `CLAUDE.md` file also helps. Marco therefore confirms that Claude Code can access the team's repository, collects the `intent.md` or `spec.md` for the change if the team has written one, and has an engineer begin the session in plan mode.